Marta, an Owner at a logistics firm on the Claude Enterprise plan, is trimming the list of Claude models that staff can pick. Halfway through she starts to worry that she could switch off too many and leave a dispatcher with nothing to chat with. She also finds that she can't turn off Haiku.

One rule answers both points. In model access settings, found in Organization settings > Models, an Enterprise organization controls which Claude models its members can use, but Haiku models are an exception. They are always available to every member and can't be disabled. This guarantees that each member has at least one model to fall back to. Marta can disable other models for the organization or leave them out of a custom role, and Haiku models remain available to her dispatchers.